A developer at an online furniture retailer defines Claude's Slack behavior for each product team in code. People keep adjusting those settings by hand, so he wrote a job that reapplies the intended values every hour. Between runs, the live configuration still drifts from what is in the repository.

Claude Tag read-only mode addresses the cause. Claude Tag is Claude acting as a teammate in Slack channels, and the Claude Tag API, in beta for Claude Enterprise organizations, lets a company's own systems set its configuration. When the same setting is changed through the API, claude.ai or Slack, the latest change takes effect, which is why hand edits overwrite the script's values. Using read-only mode stops most of those manual changes. It does not stop all of them, so the retailer still has reason to audit its channels' settings through the Claude Tag API and compare them with the repository.